**Q: Which content blocks should a chat UI display so that people see everything a Claude Opus 5.6 coding agent says about its plan and progress?**

Two kinds. Claude Opus 5.6 sends its plan and most short updates as `text` blocks. Updates longer than a sentence or two come as progress-update `thinking` blocks, which carry no text unless you ask for it.

First, send this setting along with the `thinking-display-updates-2026-08-18` beta:

```json
{"thinking": {"type": "adaptive", "display": "updates"}}
```

That puts a summary of each longer update into its block while the model's reasoning remains hidden. Second, have the UI render all the `text` blocks plus each `thinking` block that has text in it. An interface that renders only `text` blocks shows the plan and most brief notes but misses the longer updates.